**Core conversation scopes in Zoom Revenue Accelerator**

`zra:read:list_conversations`, `zra:read:conversations`, `zra:delete:conversations` and `zra:update:conversation_host` are granular OAuth scopes for Zoom Revenue Accelerator. According to the granular scopes reference in the partner-built Zoom plugin for Claude, they cover, in that order, listing conversations, getting conversation information, deleting a conversation by its ID, and updating a conversation's host ID to a new one. Every one of the four is also listed in an `:admin` form.